Before a program can call the Claude API, it needs credentials, and Claude Platform offers more than one way to supply them. One is to create a key and export it for the current shell session, where the SDK and the `ant` CLI read it automatically:

```bash
export ANTHROPIC_API_KEY="sk-ant-..."
```

That is the API key method. Signing in through the `ant` CLI, which is recommended for local development, is another, and so are Workload Identity Federation and App Attest. All four are compared under Authentication.